Priya, a site reliability engineer, maintains the service that approves or blocks her company's Claude requests. On Tuesday that service crashed repeatedly, and then its per-request records in the activity feed went silent.

The entry to look for in the Claude Compliance API is `inference_hooks_circuit_breaker_tripped`. Inference hooks call the organization's endpoint to inspect requests. When those calls cross a failure threshold, the circuit breaker trips automatically and inspection is suspended to protect live traffic.

While the breaker is tripped, the organization's failure handling setting decides what happens. With fail open, requests are allowed through uninspected; with fail closed, they are rejected. In both cases no per-request Inference hooks activities are recorded, which explains the silence Priya saw.

```http
GET /v1/compliance/activities?activity_types[]=inference_hooks_circuit_breaker_tripped
```